One item still inside its retention period is enough to stop Anthropic, on Claude Platform, from deleting the object that contains it in a customer-owned Amazon S3 bucket for the Enterprise Frontier Safeguards (EFS) beta. Anthropic reviews each day's objects for only a limited number of days, so anything it hasn't deleted by then remains, and no lifecycle rule from the setup files clears it. This behavior applies to the `slab/` prefix.